With the sandbox turned on, Claude Code can be cut off from a GitLab, Bitbucket, or Azure DevOps host, or unable to run a watch (Claude's follow-up on a merge request or pull request after `/ship`). The message then names a step you can take, and pushing the branch on your own is the alternative. Look for the words `Nothing pushed: the sandbox is on` or `Claude Code's sandbox is on, and` in what `/ship` printed.